An engineering lead has watched an automated coding assistant rush an edit, break a second file while patching the first, and leave a bigger mess than it found. She wants a single rule to put at the top of its instructions.

The "Debugging Guide for Autonomous Development" in the archived `anthropics/riv2025-long-horizon-coding-agent-demo` repository opens with such a rule. Its core principle is "Think First, Act Second". The guide tells the demo's coding agent: "ALWAYS use the Think tool before attempting to solve any problem." In the guide's examples, Think tool use appears as a written `[Think]:` entry in which the agent reasons through the issue.

The rule covers any problem, not only hard ones. The guide's stated reason is: "Thinking is not overhead - it's an investment that prevents cascading failures."